A brewery's inventory assistant runs on Claude Platform with a key the company controls. Its developer worries that the record of activity would be locked away exactly when the key stops working, and he considers building a home-made copy of the logs for that reason.

The platform separates those records from the key by design. With customer-managed encryption keys (CMEK), the Activity Feed, audit logs, and telemetry network traffic such as OpenTelemetry are kept under Anthropic's key. The purpose is to let the customer maintain compliance even if its own key can't be used.

Two things follow for the brewery. An unusable CMEK key isn't what those records are encrypted with, so that scenario alone doesn't call for the copy. And any inventory of CMEK-encrypted data should leave these three items out.